A marketing agency's administrator knows that a busy Claude project has been shared with dozens of people, but his script keeps returning exactly 20 rows.

Twenty is the default page size of the Claude Compliance API's List project collaborators endpoint. The optional `limit` query parameter sets the maximum number of results in a response. It defaults to 20 and accepts values from 1 to 100. To fetch as many entries as possible per call, he sets it to the maximum:

```bash
curl "https://api.anthropic.com/v1/compliance/apps/projects/$PROJECT_ID/collaborators?limit=100" \
    -H 'anthropic-version: 2026-10-21' \
    -H "Authorization: Bearer $ANTHROPIC_COMPLIANCE_API_KEY"
```

Since 100 is the ceiling, a project with more role assignments than that still takes several requests. When the response's `has_more` is true, he passes its `next_page` value as the `page` query parameter of the following call.